For customer stories that rest on evidence, use permission-aware quotes, define a before/after scope, give attribution and are transparent about their limitations, the Content Writer Skills - Automations.app plugin in the Claude marketplace offers a dedicated drafting skill. That Agent Skill, one of 16 in the plugin, is called content-case-study-writer.